Getting a Zoom S2S access token takes three values: `ZOOM_CLIENT_ID`, `ZOOM_CLIENT_SECRET` and `ZOOM_ACCOUNT_ID`. The first two are base64-encoded as `ZOOM_CLIENT_ID:ZOOM_CLIENT_SECRET` in an `Authorization: Basic` header, while the account ID goes in the form-encoded body beside `grant_type=account_credentials`.

```bash
curl -X POST "https://zoom.us/oauth/token" \
  -H "Authorization: Basic $(printf '%s:%s' "$ZOOM_CLIENT_ID" "$ZOOM_CLIENT_SECRET" | base64)" \
  -H "Content-Type: application/x-www-form-urlencoded" \
  -d "grant_type=account_credentials&account_id=$ZOOM_ACCOUNT_ID"
```

This request is one of the copy/paste validation commands in the REST API preflight runbook of the partner-built Zoom plugin in Anthropic's knowledge-work-plugins repository.